How does a server check the signature on a delivery from Claude Managed Agents? The signatures are HMAC signatures, so the receiving code performs HMAC verification. Before any of that, the server's endpoint has to be registered. Both steps are part of the product's webhooks feature, which comes with a set of supported event types and its own delivery semantics.